# Reading the response after creating a Claude Tag network rule

Whether a Claude Tag Bundle's network rule can be updated or deleted through the beta Claude API shows in one boolean, `read_only`, where true means the API can do neither. The time of creation is in `created_at` and the time of the last change is in `updated_at`, both formatted as date-times. The rule's own identifier is `id`, its Bundle is `bundle_id`, and `action` and `match` state what it does and to which requests. All of these, plus `type: "bundle_domain"`, make up the `BetaClaudeTagBundleDomain` object that Create Bundle Domain returns.